Sofia builds a tutoring app on the Claude API, and her database links each class to a memory store. Some links point at stores that a teammate has since shelved or removed, and she clears them by hand every Friday.

The Claude API's beta webhooks define three memory store event data types that can drive this cleanup. `BetaWebhookMemoryStoreCreatedEventData` has the `type` value `memory_store.created`, `BetaWebhookMemoryStoreArchivedEventData` has `memory_store.archived`, and `BetaWebhookMemoryStoreDeletedEventData` has `memory_store.deleted`. Each carries `memory_store_id` (the store that triggered the event), `organization_id`, `workspace_id` and `id`.

In Python, where `data` is the parsed event data object and `unlink` is her own function:

```python
if data["type"] in ("memory_store.archived", "memory_store.deleted"):
    unlink(data["memory_store_id"])
```

She reads `memory_store_id` because the `id` field is deprecated.